**Deciding where to mark a Claude request for caching**

Comparing several of an application's Claude API calls shows which content repeats unchanged, often the tool definitions and system prompt, and which content varies. Because Claude reuses stored work only when everything through the marked block is identical, a mark placed after frequently edited text keeps losing its cache. The aim is to position marks for maximum reuse and minimum invalidation. Choosing these positions, called cache breakpoints and set with `cache_control`, is the key to getting results from prompt caching.